**Adding and archiving a tunnel certificate from Rust (beta)**

Creating a certificate for a tunnel is a `POST` to `/v1/tunnels/{tunnel_id}/certificates`, which the Anthropic Rust SDK sends with `create(CertificateCreateParams)`. A `GET` on that same path, sent by `list(CertificateListParams)`, returns `Page<BetaTunnelCertificate>`. Appending `/{certificate_id}` reaches one certificate through `retrieve(CertificateRetrieveParams)`. Deleting a certificate isn't offered, but `archive(CertificateArchiveParams)` posts to `/v1/tunnels/{tunnel_id}/certificates/{certificate_id}/archive`. Creating, retrieving and archiving each resolve to a `BetaTunnelCertificate`. These methods are reached through the nested beta accessor `client.beta().tunnels().certificates()`.

```text
client.beta().tunnels().certificates().archive(CertificateArchiveParams)
    -> BetaTunnelCertificate
```